**Q: We're spread across a few clouds, so before I get attached to Claude Sonnet 5.5, where can I actually run it?**

Anthropic lists five places where Claude Sonnet 5.5 is available:

- the Claude API
- Amazon Bedrock
- Claude Platform on AWS
- Google Cloud
- Microsoft Foundry

Amazon Bedrock and Claude Platform on AWS appear as separate entries, so a team on AWS has two listed routes to the model. Teams working with Google or Microsoft reach it through Google Cloud or Microsoft Foundry. In a Messages API call, the model ID for Claude Sonnet 5.5 is `claude-sonnet-5-5`.